**`.claude/classifiers/` and `def.yml`**

`.claude/classifiers/` is where a repository keeps its custom Claude Approvals classifiers, each a question that a Claude model answers about a pull request. Every classifier gets its own folder, on the default branch, with a name made of lower-case letters, digits, and `_`. The folder contains `def.yml`, which holds the question and the answers to pick from. Rules refer to the classifier by its folder name with the prefix `repo/`:

```text
File:         .claude/classifiers/change_risk/def.yml
Name in rule: repo/change_risk
```

Claude Approvals is in public beta on Team and Enterprise plans.